**The passed session credential in Claude Desktop on 3P SSH remote sessions**

The session's credential is what Claude Desktop on third-party (3P) hands to the Claude Code engine on an SSH host, unless the host's launcher starts Claude Code or the configured kind needs a sign-in on the host. With it, the engine makes model requests without using the host's AWS profile, SSO cache, or instance or container role; its Azure CLI sign-in or managed identity; or Google application default credentials. Commands, hooks, and local MCP servers on the host run as the SSH user and may be able to use those credentials anyway.